**How do I change whether a plugin our organization owns is installed for everybody, or just for one team, through the API?**

Use the Set Plugin Installation Setting endpoint of Anthropic's Plugins API, which is open to Claude Enterprise organizations only:

```
POST /v1/organizations/plugins/{plugin_id}/installation_settings/{target}
```

One call sets or changes the installation setting of an organization-owned Plugin for one target. The target is either the whole organization or a single RBAC Group, so a team that has its own RBAC Group can hold a setting of its own. The value to apply goes in the `installation_preference` body parameter. Plugins owned by an individual member are outside this endpoint's reach, and a request for one returns 404.